Halima added the protocol SDK to her new Rust weather project and began typing in server code meant for Claude for Desktop. The code also refers to `serde`, `reqwest` and `anyhow`, which her manifest doesn't list yet.

The Rust weather server from the Model Context Protocol (MCP) tutorial needs five crates besides `rmcp`, the MCP SDK for Rust. They are `tokio` 1.53 with the `full` feature, `reqwest` 0.13 with `json`, `serde` 1.0 with `derive`, `serde_json` 1.0 and `anyhow` 1.0. The package uses the 2024 edition. Her complete `Cargo.toml` becomes:

```toml
[package]
name = "weather"
version = "0.1.0"
edition = "2024"

[dependencies]
rmcp = { version = "3.4", features = ["server", "macros", "transport-io"] }
tokio = { version = "1.53", features = ["full"] }
reqwest = { version = "0.13", features = ["json"] }
serde = { version = "1.0", features = ["derive"] }
serde_json = "1.0"
anyhow = "1.0"
```

The project requires Rust 1.88 or higher, the minimum that `rmcp` declares.